A researcher who wants to find biomedical data anywhere on Synapse, or to see how a Synapse project is laid out, can do so from a conversation with Claude. Pulling up details about one's own data assets is possible too, but that part is limited to authorized users. The tool that provides these abilities is the Synapse.org integration, whose developer is Sage Bionetworks.